**Questions and answers: getting data files into Claude Managed Agents from Java**

*Can I pass a local path straight to a session?*

A Managed Agents session (beta) takes a file ID, so the file is uploaded first. In the Anthropic Java SDK the upload goes through `client.beta().files().upload(...)` with `FileUploadParams`, which lives in `com.anthropic.models.beta.files`:

```java
var client = AnthropicOkHttpClient.fromEnv();

var file = client.beta().files().upload(FileUploadParams.builder()
    .file(Path.of("data.csv"))
    .build());
```

The value of `file.id()` is what every later mount refers to.

*What describes the mount?*

`BetaManagedAgentsFileResourceParams`, from `com.anthropic.models.beta.sessions`, describes it. Its `.fileId(...)` says which uploaded file is meant, and its `.mountPath(...)` says at which path the file is mounted, for example `"/data.csv"`.

*How do I have the file in place when the session starts?*

Add the resource while building `SessionCreateParams`. The agent and environment must already exist; here they are `agent` and `environment`.

```java
var session = client.beta().sessions().create(SessionCreateParams.builder()
    .agent(agent.id())
    .environmentId(environment.id())
    .asyncTools(BetaManagedAgentsSessionAsyncToolsEnabledParams.builder().build())
    .addResource(BetaManagedAgentsFileResourceParams.builder()
        .fileId(file.id())
        .mountPath("/data.csv")
        .build())
    .build());
```

*The session is already open and the user has just supplied another file. Do I need a new session?*

No. Upload the new file the same way, then attach it through the session's resources endpoint with `ResourceAddParams`, imported from `com.anthropic.models.beta.sessions.resources`. The same file resource type is wrapped inside it:

```java
var extra = client.beta().files().upload(FileUploadParams.builder()
    .file(Path.of("extra.csv"))
    .build());

client.beta().sessions().resources().add(session.id(), ResourceAddParams.builder()
    .betaManagedAgentsFileResourceParams(BetaManagedAgentsFileResourceParams.builder()
        .fileId(extra.id())
        .build())
    .build());
```

The session ID is the first argument, and the file is named inside the parameters.